A maintainer has concluded that her published Claude Code add-on cannot keep its identifier, and a new label on screen will not solve the problem. She worries about everyone who already has it installed, since changing a published `name` in the `claude-plugins-official` marketplace breaks installs with a `plugin-not-found` error.

The README of anthropics/claude-plugins-official provides a path for cases where a rename is "genuinely unavoidable". She adds an entry to the top-level `renames` map in `.claude-plugin/marketplace.json`, with the old slug (the plugin's `name` value) as the key and the new slug as the value:

```json
"renames": {
  "old-name": "new-name"
}
```

The Claude Code plugin loader reads this map and transparently rewrites the old slug to the new one on the user's next sync, so existing installs auto-migrate. When only the UI label needs to change, the README says to use `displayName` instead.